Dev is a computer science student who has chatted with Claude but has never called it from a program. He does not know where credentials come from, how to carry a back-and-forth exchange, or how to show text while it is being produced. His starting point is "Accessing Claude with the API", the first module of the Claude Academy course "Building with the Claude API". Its lessons are Accessing the API, Getting an API key, Making a request, Multi-Turn conversations, System prompts, Temperature, Response streaming and Structured data. The API key lesson matches his credentials question, Multi-Turn conversations matches the back-and-forth, and Response streaming matches the display question. Dev can work through the eight lessons in that order at academy.claude.com and finish with the module's quiz on accessing Claude with the API.